The builder of `BetaManagedAgentsFileResourceParams` produces a file resource, meaning an uploaded file that is attached to a Managed Agents session. Two of its methods supply the details. `.fileId(...)` identifies which uploaded file is meant, using the ID returned by the upload, and `.mountPath(...)` gives the path where the file is mounted, for instance `"/data.csv"`. The class is a beta type of the Anthropic Java SDK and is imported from `com.anthropic.models.beta.sessions`.

```java
import com.anthropic.models.beta.sessions.BetaManagedAgentsFileResourceParams;

var params = BetaManagedAgentsFileResourceParams.builder()
    .fileId(file.id())
    .mountPath("/data.csv")
    .build();
```